# Troubleshooting: a member keeps a capability after you turned it off (Claude Enterprise custom roles)

**Symptom.** You turned off Claude Code remote control in a custom role on a Claude Enterprise plan, and a member whose role is set to "Custom" can still use it.

**Background.** Claude Code remote control and Claude Code cloud sessions are turned on in custom roles that already granted Claude Code, which kept users' access unchanged. Each is restricted by turning it off under **Claude Code** on the role's Capabilities tab.

**Check 1: the change may not have arrived.** Confirm that you clicked "Save role" after editing the role in **Organization settings > Roles**. A saved change can take up to 15 minutes to apply, and the member may need to refresh their browser.

**Check 2: another role may grant it.** Permissions from several custom roles are additive. A member of multiple groups receives the union of those groups' roles, so an "off" toggle in one role can't cancel an "on" toggle in another. Mobile app restrictions are the exception: a Claude Mobile restriction in any one of the member's custom roles applies.

To find the other role:

1. Go to **Organization settings > Members**.
2. Open the "⋮" menu on the right side of the member's row.
3. Select "View effective role."
4. On the Capabilities tab, find the capability and read its "Granted by [role name]" label.

The menu item appears only for Custom members who have at least one custom role assigned through a group.

**Fix.** The view is read-only, so edit the role named in the label. That edit affects all members in the groups assigned to that role, not just this member.